# Upgrade Planning Sheet: Leaving Claude Opus 5

An application that edits its history and sends thinking blocks back may have run cleanly on Claude Opus 5, because on the Claude API that model doesn't run the prefix check and its blocks aren't covered. The check tests whether `system`, `tools`, and earlier messages are unchanged since a thinking block was produced. It runs on the Claude API and some cloud platforms, for blocks that a model with preserved thinking produced, on requests to one of those models. Answer three questions before switching, assuming `prefix_mismatch_behavior` stays unset.

**1. Which model is the target?**

| Target | Failed check returns |
| --- | --- |
| Claude Opus 5.6, Claude Sonnet 5.6, Claude Fable 5.2, Claude Mythos 5.2, Claude Mythos 5.1 | 400 error |
| Claude Opus 5.5, Claude Sonnet 5.5, Claude Haiku 5.5, Claude Fable 5.1 | 400 error or no error |

**2. Is the workload batched?** The Message Batches API departs from the table. Items without the setting receive no error, and the API can drop the blocks that fail.

**3. Which platform, and since when?** This matters for the second row only.

| Platform | The 400 error applies to |
| --- | --- |
| Amazon Bedrock | AWS accounts whose first use of any Claude model on Bedrock was on or after August 31, 2026 |
| Claude Models on Google Cloud (Google managed) | Google Cloud projects whose first use of any Claude model there was on or after August 31, 2026 |

An account or project that began earlier can see either result. For example, a team moving to Claude Opus 5.5 on a Bedrock account with Claude usage from before the cutoff has to plan for both rejection and a failure with no error.